**List Connectors (Claude Platform, beta Organization API)**

List Connectors is an endpoint of the beta Organization API on the Claude Platform. It is called with the GET method on a fixed path:

```
GET /v1/organizations/connectors
```

The endpoint lists the Connectors that belong to the organization. The list is ordered by when each Connector was added, and the most recently added one comes first. The path contains no connector ID, since the call covers the organization's Connectors as a group.